The AI security server endpoint in Inference hooks is the address that a Claude Enterprise organization configures for verdict requests. Anthropic calls it with an HTTPS `POST` whose body carries the conversation transcript, and the server decides to allow or deny. After the organization generates its signing secret, each request is signed according to the Standard Webhooks specification, which lets the server verify that Anthropic sent it.